**Q: Our company's MCP server works nicely and a handful of people have added it to Claude. How do we get it in front of more users?**

Submit it to Claude's Connectors Directory. Organizations can submit their Model Context Protocol (MCP) servers there for broader availability. The name follows from how Claude presents these servers: an MCP server that someone adds to Claude appears to them as a connector. There are requirements to look over first, and Anthropic's guide "Submitting to the Connectors Directory" is where you review them and submit your connector. Also confirm that every tool on your server declares both `readOnlyHint` and `destructiveHint`, since all MCP tools must carry the two annotations.